An indie app developer subscribed to Max 20x some time ago. Now a Claude Code plan comparison lists Pro, Max, Ultra, Team, and Enterprise, and he can't tell which column is his. He worries that an upgrade he never heard about holds features that he lacks.

The plans were renamed. Ultra is the new name for the Max 20x plan, and Max is the new name for Max 5x, so his column is Ultra. He can confirm this by looking at his subscription on claude.ai.

In Claude Code, Max and Ultra have the same features. Both include cloud sessions, Remote Control, and the `/big-bets` command, for example, and neither includes Code Review. Choosing between them is not a question of Claude Code features. Usage limits and pricing are on the Claude pricing page at claude.com/pricing.